**One Claude API request of mine can run several web searches in a row. Do I need to do something so the earlier results aren't reprocessed on each pass?**

Your request needs at least one `cache_control` marker, and the Claude API handles the rest. With prompt caching enabled, when a server tool such as web search, web fetch or code execution is used, the API automatically places a cache breakpoint on the server tool result before running the next iteration of the agentic loop. Later iterations within the same request read the growing prefix from cache instead of processing it again.

A request with no `cache_control` marker gets no automatic breakpoint. One way to supply a marker is `cache_control: {"type": "ephemeral"}` on the last tool in `tools`.